**How do I shrink a long Claude conversation without invalidating the thinking in recent turns?**

*Our agent summarizes old turns client-side and keeps the last few verbatim. We'd like the thinking blocks in those last turns to survive. Does the Claude API have a supported way to do this?*

Yes: on-demand compaction, a beta enabled with `compact-2026-09-04`. It is the append-only form for keep-tail compaction (summarize the older messages, keep the recent ones) and for background compaction (summarize while the conversation continues). Thinking in the kept turns stays valid on models with preserved thinking. You ask for it by adding this field to a request:

```json
"compaction": {"type": "summarize"}
```

The form is offered on the Claude API, Claude Platform on AWS, Google Cloud Vertex AI, Microsoft Foundry and Claude in Amazon Bedrock (`bedrock-mantle`), and the supported models differ by platform.